Priya is writing a Python agent that drafts lab reports for researchers. She wants a researcher to be asked when Claude is unsure how to proceed, and she has been hunting for a separate question handler to register.

In the Claude Agent SDK, clarifying questions arrive through the same callback that handles tool approvals. Claude asks by calling the `AskUserQuestion` tool, and that call triggers the `canUseTool` callback, named `can_use_tool` in Python, with the tool name set to `AskUserQuestion`. Her first step is therefore to pass that callback in the query options:

```python
from claude_agent_sdk import ClaudeAgentOptions


async def handle_tool_request(tool_name, input_data, context):
    # Prompt user and return allow or deny
    ...


options = ClaudeAgentOptions(can_use_tool=handle_tool_request)
```

When `tool_name` is `"AskUserQuestion"`, `input_data` contains Claude's questions, which Priya shows to the researcher. A TypeScript application passes `canUseTool` in its options and reads `toolName`.